A user who names a budget for latency work on a Claude API application has approved every run within that amount, and anything beyond it is unapproved. That spending approval says nothing about commits or branch switches, which are asked about on their own. Likewise, agreeing to begin a related workflow does not carry over to its billed runs or sign-offs. Keeping each of these consents distinct, with nothing billed running before a yes, is part of the ground rules of `/claude-api latency-optimize` in the claude-api skill.